**Why can't Claude create a file in a folder where I only denied reading?**

*I put `Read(~/secrets/**)` in `permissions.deny`. I thought that only stopped Claude Code from viewing files, but Claude was also blocked from creating a new one there. Bug?*

That is intended behavior. A `Read(...)` deny rule also blocks the Edit and Write tools on the same path, and the block includes creating a new file in that location. The reasoning is that both tools change content Claude has to be able to read back, so a path that is off limits for reading is off limits for those changes too.

One version condition applies: for the Write tool, the `Read` deny check requires Claude Code v2.1.228 or later. On an older version, don't count on a `Read(...)` deny rule to stop Write.